**Q: We already have severity levels and an incident commander rotation. If we adopt Anthropic's On-Call Kit, we have to swap all that for its process, correct?**

No. The kit's policy template, `templates/ONCALL.md`, says the kit "plugs into that process and does not replace it." Three things stay with your existing incident-management process: incident severity levels, incident command and stakeholder communications. The template includes a placeholder where you link to your own incident process or severity definitions. It also sets two limits on Claude's role in the incident channel. Under the policy, Claude never runs an incident, and it never communicates to stakeholders beyond the on-call channel. Your commander keeps running incidents, and updates to people outside that channel continue to come through your own process.